`--client-id` and `--client-secret` are the `claude mcp add` flags that give Claude Code pre-configured OAuth credentials for a Model Context Protocol (MCP) server. The first passes your app's client ID. The second prompts for the secret with masked input.

```bash
claude mcp add --transport http \
  --client-id your-client-id --client-secret --callback-port 8080 \
  my-server https://mcp.example.com/mcp
```

Here `--callback-port` sets the OAuth callback port, which should match the port in any redirect URI you registered. These flags apply only to HTTP and SSE transports.